**`client.beta.sessions.create` in the Slack data analyst bot**

`client.beta.sessions.create`, in the beta namespace of the Anthropic Python SDK, opens a Claude Managed Agents session. The Claude Cookbook's Slack data analyst bot (published April 8, 2026) creates one session per Slack thread. It passes the saved environment ID, the agent's ID and version (held in `ANALYST_AGENT`), any mounted files as `resources`, a title, and `metadata` holding the Slack channel and thread timestamp. With those two coordinates on the session, anyone reading the event stream knows where to reply.

```python
session = client.beta.sessions.create(
    environment_id=ANALYST_ENV_ID,
    agent={"type": "agent", **ANALYST_AGENT},
    resources=resources,
    title="".join(c for c in question if c.isprintable())[:80],
    metadata={"slack_channel": channel, "slack_thread_ts": thread_ts},
)
```